`Instanceevent` is the Zoom Calendar API operation that lists all instances of a specified recurring event, using GET. `Moveevent`, a POST, moves the specified event from one calendar to another specified calendar. Both extend the single-event path with a final segment, `instances` or `move`, according to the Calendar reference in the partner-built Zoom plugin in anthropics/knowledge-work-plugins.

```
GET  /calendars/{calId}/events/{eventId}/instances   Instanceevent
POST /calendars/{calId}/events/{eventId}/move        Moveevent
```